Who runs the tool calls when a Claude request with code execution sits in a batch and the client is no longer connected? They run on the server side, in the agentic loop that also serves synchronous Messages API requests. One loop is shared by both modes of calling Claude. For a request sent through the Message Batches API, the component responsible for running that loop is the batch worker.